**Tracking changes to Claude Code spend limits**

When someone sets up or removes a Claude Code spend limit, whether it applies to one member or serves as the workspace default, the Claude Compliance API activity feed logs it. A new limit appears as `workspace_member_spend_limit_created` and a removed one as `workspace_member_spend_limit_deleted`. An adjustment to the amount of an individual member's limit is logged as `workspace_member_spend_limit_updated`. These records come from `GET /v1/compliance/activities`.

```
GET /v1/compliance/activities?activity_types[]=workspace_member_spend_limit_created
```